To show developers what a more complex skill looks like when it is actively used in a production AI application, Anthropic published the skills behind Claude's document capabilities. They handle document creation and editing, and the README describes them as open source under Apache 2.0. All four sit in the GitHub repository anthropics/skills, in subfolders named `skills/docx`, `skills/pdf`, `skills/pptx` and `skills/xlsx`.